Step 6, Generate Redline Suggestions, of the `/review-contract` skill in the Legal plugin of Anthropic's knowledge-work-plugins repository applies to every deviation rated YELLOW (Negotiate) or RED (Escalate). For each one, Claude is told to provide four items: the current language quoted from the contract, a suggested redline giving specific alternative language, a brief rationale suitable for sharing with the counterparty, and a priority showing whether the change is a must-have or a nice-to-have in negotiation.